The night shift begins at a hotel, and the concierge agent should know from now on that the restaurant and spa are closed. The developer has been gluing that note onto every guest message, which makes operator context look like something the guest said.

Claude Managed Agents (beta) has an event for this: `system.message`. It appends system-level context, and that context holds for the current turn and for the turns after it, so one send replaces the repeated gluing. It travels the same way a `user.message` does, inside the `events` array of a SendEvents request, with only the `type` changed:

```json
{
  "events": [
    {
      "type": "system.message",
      "content": [
        { "type": "text", "text": "The restaurant and spa are closed until 7 a.m." }
      ]
    }
  ]
}
```

Not every model accepts the event. Claude Haiku 5.5 does, for instance, and Claude Sonnet 5 does not.